# How to build the SAML connection between OneLogin and Claude

These steps create the Claude application in OneLogin and configure its SAML settings for single sign-on (SSO). They apply to Claude Team plans, Enterprise plans, and Console organizations with a parent organization.

**Before you begin:** start the SSO setup flow in your Claude organization's settings. This WorkOS setup flow displays the values that you will copy into OneLogin, so leave it open beside the OneLogin Admin portal.

**Create the application**

1. Go to Applications → Applications → Add App in the OneLogin Admin portal.
2. Search for "SAML Custom Connector".
3. From the results, select "SAML Custom Connector (Advanced)".
4. Name the app "Claude" and click "Save".

**Enter Claude's values in OneLogin**

5. Open the Configuration tab.
6. Fill in three fields with values from the WorkOS setup flow: Audience (EntityID), ACS (Consumer) URL, and ACS URL Validator. The validator is either a regex or an exact match of the ACS URL.
7. Set SAML initiator to Service Provider.
8. Set SAML nameID format to Email.

**Hand OneLogin's details back to Claude**

9. Switch to the SSO tab and download the Issuer URL metadata.
10. Return to the WorkOS setup flow and upload the metadata when it prompts you.

The SAML settings are now entered on both sides. Attribute mapping, provisioning, assigning people and a test login remain before the setup is complete.